A greenhouse controller written in Go may open vents at Claude's request only when the wind sensor reads calm, so the developer wants every action to pass through their own code. Conditional execution like this calls for a manual tool loop in the Claude API's Go SDK instead of the beta tool runner. The loop has four parts: define tools with `ToolParam`, check `StopReason` on each response, execute the tools yourself, and feed `tool_result` blocks back.

```go
ventTool := anthropic.ToolParam{
    Name:        "open_vent",
    Description: anthropic.String("Open a greenhouse vent"),
    InputSchema: anthropic.ToolInputSchemaParam{
        Properties: map[string]any{"vent": map[string]any{"type": "integer"}},
    },
}
tools := []anthropic.ToolUnionParam{{OfTool: &ventTool}}
```

Each pass calls `client.Messages.New` with a model such as `claude-opus-5-6`, appends `resp.ToParam()` to the history before processing tool calls, and reads `resp.StopReason`. The wind check sits in the step where the controller executes the tool.